Marcus, a front-end developer at a travel startup, has just finished a date-picker widget and a checkout page. Neither has any tests, and an older test for the login page no longer passes. He would like Claude to write the missing ones and repair the old one.

All three jobs fall to `cypress-author`, a skill in the Cypress plugin for Claude. It creates, updates and fixes Cypress tests, and it handles both E2E (end-to-end) tests and component tests, so the checkout flow and the single widget are each in scope. The skill is meant for requests to create tests, add tests, write tests or update tests, to test a given file or component, or to start a new spec, meaning a test file. Marcus can ask Claude to "test this component" for the date picker, request a new spec for checkout, and ask for a fix to the login test.